The MCP connector, the beta Claude feature that reaches remote Model Context Protocol (MCP) servers from the Messages API, is not eligible for zero data retention (ZDR). It is also not eligible for HIPAA. These statuses apply to `/v1/messages` requests that include `mcp_servers`. Data exchanged with MCP servers, including tool definitions and execution results, is retained under Anthropic's standard data retention policy.